**`trusted_guest_id` on `meeting_assistant_updated` activities (Claude API compliance feed)**

On a `meeting_assistant_updated` activity from the Claude API's `GET /v1/compliance/activities`, `trusted_guest_id` is an optional, nullable string holding the tagged ID of an external guest, the same ID that appears on `meeting_trusted_guest_added`. It is set only when `action` is `guest_trusted` or `guest_trust_removed`, the actions recording that the Claude Meetings assistant was told whether to treat an external guest as a colleague in the meeting. A guest with no lasting ID, for example a person who joined by phone, has no `trusted_guest_id` on the record.

```json
{
  "type": "meeting_assistant_updated",
  "action": "guest_trusted",
  "trusted_guest_id": "mttg_01HX..."
}
```